**What the Meeting SDK macOS preflight runbook is and where it starts**

The Zoom plugin is a partner-built Claude plugin for planning, building and debugging Zoom integrations, kept in the anthropics/knowledge-work-plugins repository on GitHub. Its `meeting-sdk/macos` skill contains a file named `RUNBOOK.md`, titled "Meeting SDK macOS 5-Minute Preflight Runbook". A developer is meant to work through it before deep debugging of a Zoom Meeting SDK integration on macOS.

The file has a modest status within the skill. The entrypoint is `SKILL.md`, and the runbook describes itself as an operational convention that is recommended, not as a required skill file.

Its first check concerns the integration surface, meaning the route by which the app reaches a Zoom meeting. The developer confirms that the project is a Meeting SDK embed path for macOS and does not rely only on a REST `join_url`. Wrapper platforms get a separate remark: Web, React Native and Electron require extra runtime and bridge checks.

The same step sets an order for interface work. The default, full UI comes first, and a custom UI follows only after joining and starting meetings is stable.

One caution applies to every SDK and API name involved. Such names can drift from one version to another, so the runbook asks that current names be validated against the docs or raw docs before release. For macOS it points to these official pages:

- https://developers.zoom.us/docs/meeting-sdk/macos/
- https://marketplacefront.zoom.us/sdk/meeting/macos/annotated.html